**Python SDK v1.0 and `compaction_control`**

Version 1.0 of the Claude API's Python SDK removed `compaction_control`, the tool runner parameter for client-side compaction (having the SDK replace a long history with a summary written by Claude). From v1.0 onward, the Python tool runner has no support for it. Compaction remains possible for Python users through server-side compaction at a token threshold, which works with the tool runner: the request carries the `compact_20260112` edit in its `context_management` parameter.